Once your PHP code has run a custom tool for a Claude Managed Agents session, the agent still needs the output. Running it assumes the `evaluated_permission` on the `agent.custom_tool_use` event was checked beforehand, with an `ask` confirmed ahead of the run and a `deny` never run or answered. The output travels through `$client->beta->sessions->events->send()`, referencing the request's event ID, in an event of type `user.custom_tool_result`.

```php
$result = [
    'type' => 'user.custom_tool_result',
    'customToolUseID' => $event->id, // agent.custom_tool_use event
    'content' => [['type' => 'text', 'text' => 'All 42 tests passed.']],
];

$client->beta->sessions->events->send($session->id, events: [$result]);
```